**Q: Is it true that nothing can stop a developer from launching Claude Code with `--dangerously-skip-permissions`?**

No. A Claude Enterprise admin can disable that flag with the setting `permissions.disableBypassPermissionsMode: disable`. Two related controls are available to the same admins:

| Goal | Setting |
|---|---|
| Disable `--dangerously-skip-permissions` | `permissions.disableBypassPermissionsMode: disable` |
| Force sandbox mode | `sandbox.enabled` |
| Disable auto mode | `disableAutoMode: disable` |

On Claude Console/API there is no native UI for any of the three. Settings there have to reach developer machines through MDM tools such as Jamf or Intune, or through config management such as Ansible or Puppet.